A facilities director has both contracts and his usage numbers in a Claude Cowork working folder, but he is unsure how to word the request. A vague "summarize this renewal" would not give him something he can hold during the call.

Claude Academy supplies a prompt for exactly this, to be copied into Claude Cowork:

```
Compare the current agreement to the renewal proposal and summarize every material change as a redline table (clause, current, proposed, our position). Then write the negotiation brief: our leverage, their likely pushback, three asks ranked by value, and the walk-away line. Keep it to one page I can take into the call.
```

It asks for two deliverables: a four-column table of contract changes and a one-page brief. The walk-away line is the point at which he would leave the table. The prompt works with or without the Operations plugin.